How many seconds does a line of dialogue need on Seedance 2.0? Natural speech runs at roughly 2 words per second (2.5 is quicker yet still sounds natural), so the word count is halved and rounded up:

```
ceil(words / 2)
```

A 23-word segment therefore gets 12 seconds. Results below 4 are raised to 4, and anything above 15 signals that the text must be divided into two segments where a sentence ends. This per-segment procedure is the duration picking algorithm of the QuickDesign skill, set out in `script-and-duration.md`.